"What if the cleanup throws away something we needed?" asks the owner of a translation agency, whose Claude Managed Agents assistant keeps client terminology notes. The developer had planned to write a backup script before letting anything reorganize them.

With Dreams, a research preview feature on the Claude API that requires requesting access, the original notes are not touched. A dream is a job in which Claude reads a memory store (the agent's saved notes) along with past session transcripts, and it never modifies that input store. Its results go to a separate output memory store, whose ID is listed in the dream's `outputs` array.

Once the dream's `status` is `completed`, the developer can review the output store with the Memory Stores API or in the Claude Console. A good result can be attached to future sessions; an unsatisfactory one can be deleted or archived, leaving the terminology notes exactly as they were.